With analysis and charts complete, a research team lead needs to tell the publishing desk how much longer a post-results note will take. The last two steps of the five-phase workflow in the earnings-analysis skill, found in the earnings-reviewer plugin of Anthropic's financial-services repository, give her the figures.

Phase 4, Report Creation, takes 2-3 hours and produces an 8-12 page DOCX report with a specific structure; the page-by-page templates and formatting requirements are in references/report-structure.md. Phase 5, Quality Check & Delivery, takes 30 minutes and verifies four things before delivery: content, formatting, accuracy and timeliness. Its checklist and list of common mistakes are in references/best-practices.md. Timeliness matters because the skill requires publication within 24-48 hours of the earnings release.